**Q: I've been using claude.ai/design for a while. Is that site sticking around as its own separate thing?**

Only for a limited time. Anthropic moved Claude Design, previously a standalone product, into Claude itself, and it said that the standalone site at claude.ai/design stays up until December 14, 2026. The news came in the changelog entry announcing that Claude Docs, Claude Slides, and Claude Design were out of beta, which summarized it by saying that standalone Claude Design "folds into Claude by December 14." According to that entry, Claude Design is available on every Claude plan, including Free.